How can you tell that OAuth sign-in works for an MCP server that Claude reaches through an MCP tunnel in Claude Enterprise? Complete both user actions first: signing in at your identity provider and approving access. Then look in claude.ai at the server's connector, which is the entry an organization Owner added for it. The result to look for is the connector showing as connected. Any other outcome calls for the sign-in troubleshooting entries for MCP tunnels.